**Q: Why did Netomi pick Claude for Cortex? Did they compare it with anything else?**

They did. Cortex is the interface in Netomi's ADX Studio where teams describe business objectives in natural language for Claude to reason through, and Founder and CEO Puneet Mehta said that work takes sophisticated reasoning, which is why Netomi chose Claude. By his account, Netomi evaluated five frontier models in Cortex, and Claude Fable 5.2 came out ahead on the four measures Netomi cares about most: reliability, accuracy, safety and quality. The result comes from Netomi's own evaluation, as Mehta reported it in Anthropic's customer story.